**Stray arrow keys and reversed scrolling in a JetBrains IDE**

Turning the wheel can produce arrow-key input you never typed, or scroll events pointing the wrong way, when Claude Code's fullscreen rendering (research preview) runs inside a JetBrains IDE. Claude Code notices the problem while running and compensates without any setup, and it displays a hint on your first scroll when the bug is detected. The faulty events come from the JetBrains IDE terminal in 2025.2, and moving to 2025.3 or a newer release is the route to the best scrolling.